# How to add a tunneled MCP server as a connector in Claude Enterprise

After the tunnel stack for a Claude Enterprise MCP tunnel is running, each MCP server behind it needs one custom connector in claude.ai. The work is split between the engineer who deployed the stack and an Owner (an Owner or Primary Owner of the organization). If you are deploying another install of a tunnel that already exists, skip every server that has a connector.

## Engineer: prepare the details

Build the connector URL from three parts in order: the route name, the tunnel domain shown on the tunnel's page, and the server's path.

```
https://docs.abc123.tunnel.anthropic.com/mcp
```

In this example `docs` is the route name and `/mcp` is the path. Send the Owner this URL, the authentication settings to choose, and the OAuth client ID if there is one.

Before you hand over, look at where the OAuth authorization server sits. When it is inside your network, or its source-IP allowlist blocks Anthropic, two cases replace the steps below. With no route for it on the tunnel, set up OAuth sign-in instead. With a route but no split metadata, set the Tunnel OAuth configuration instead.

## Owner: create the connector

1. In claude.ai, open **Organization settings > Connectors** and click **Add** or **Add connector**.
2. Pick the custom connector option, and choose **Web** if the dialog asks for a type.
3. Enter the connector URL, check or enter the name, and choose the authentication settings that the engineer specified.
4. Keep **Tunnel OAuth configuration** off, and click **Add**.

Repeat the procedure once for every MCP server that still lacks a connector.